In some jurisdictions, both the employee-representation analysis and the employment agreement terms depend partly on who manages a new hire day to day. A manager based locally and a manager working remotely from headquarters can lead to different results. This is why legal is told to ask HR which of the two arrangements applies to a foreign hire, a question drafted under Step 3 of the international-expansion skill in Anthropic's employment-legal plugin.